To keep inference for a single Claude Messages API call on US-based infrastructure only, a developer sends the value `"us"`. To let the call be served from whichever geography is available, which favors performance and availability, the value is `"global"`, and this second option is the default. Both values belong to the `inference_geo` parameter of `POST /v1/messages`, which Claude 4.6 and later models support.